Release notes for a warehouse inventory app are due, and one line reads, "Our assistant now runs on a newer Claude model." The developer wants that line to link to Anthropic's own introduction of the model, something customers can read, rather than to a third-party news story or a technical table.

The right target is the announcement for Claude Sonnet 5.6, which is the launch post on anthropic.com: https://www.anthropic.com/claude-opus-5-6-and-sonnet-5-6. The address contains `opus-5-6` as well as `sonnet-5-6`, and it is still the correct link for Claude Sonnet 5.6.

He can make the line more exact by naming the model and its date: Claude Sonnet 5.6, model ID `claude-sonnet-5-6` on the Claude API, was released on December 21, 2026. Customers who ask about safety evaluations need a different document, the system card at https://www.anthropic.com/document/claude-opus-5-6-sonnet-5-6-system-card.